Daniel reviews new client files at a brokerage. A colleague has already had one client's paperwork turned into a structured record, and Daniel now wants to know how risky the client looks, which rule produced each result, and what needs to go to someone more senior.

The `kyc-rules` skill, part of the KYC Screener plugin on the Claude marketplace, is meant for this stage. Its listing says that it applies the firm's KYC/AML rules grid to a parsed onboarding record. KYC means "know your customer" and AML means "anti-money laundering". The skill assigns a risk rating, lists every rule outcome with the rule cited, and flags what is missing or escalation-worthy. With a rule cited beside each outcome, Daniel can trace a result back to the grid.

One condition applies to the sequence: `kyc-rules` is to be used after `kyc-doc-parse`, the plugin's skill that parses the onboarding packet.